Three errors dominate in analytics agents, by Anthropic's account, and each has a countermeasure. Against retrieval failure, skills ensure the agent reliably locates the governed answer and uses it correctly. Against staleness, maintenance and validation processes keep things from rotting while the business changes. Against entity ambiguity, data foundations and sources of truth narrow the plausible entities down to one governed answer. These layers make up Anthropic's agentic self-service analytics stack, described in the June 2026 article "How Anthropic enables self-service data analytics with Claude".